**The offer letter template in Anthropic's job-post-builder skill**

Anthropic's Small Business plugin, kept in the GitHub repository anthropics/knowledge-work-plugins, includes a skill called job-post-builder. One of that skill's reference files, `offer-letter-template.md`, is the base template for the offer letter, which is produced as a .docx file. The template is written with `[BRACKETED FIELDS]`. Each one is either replaced with an actual value or left as a placeholder for the user to fill in, and any placeholder that remains is marked clearly so that the unfinished parts are obvious before the letter goes out.

The letter begins with the company letterhead, the date, the candidate's address and a greeting. Its opening paragraph offers the position and holds a slot for a brief, specific, warm note on what impressed the employer about this candidate. The template's own example of such a note is "your approach to the product design challenge and your thoughtful questions about the team's roadmap".

Six sections follow, in this order: Position Details, Compensation, Benefits, Conditions of Employment, Employment At-Will and Acceptance. The hiring manager's sign-off comes after them, and the letter ends with a block where the candidate signs, dates and prints their name.

Position Details is a table with seven rows:

| Row | What goes in it |
|---|---|
| Position Title | The job title |
| Department | The department |
| Reports To | The manager's name and title |
| Employment Type | Full-Time or Part-Time |
| FLSA Status | Exempt or Non-Exempt |
| Start Date | The proposed start date |
| Work Location | An office address, Remote, or Hybrid with on-site days specified if applicable |